**The default Workspace in a Claude Console organization**

The default Workspace has restrictions that set it apart within a Claude Console organization. It cannot be renamed, its color cannot be changed, and it cannot be archived or deleted. A spend limit cannot be set on it either. To manage the default Workspace, go to the API keys page (platform.claude.com/settings/keys) and select "Default" from the Workspace dropdown menu.